# Text extraction and visual verification compared

Anthropic's `ib-check-deck` skill, found in the Pitch Agent plugin of the `anthropics/financial-services` repository, examines an investment banking deck through both its extracted text and its appearance. The deck comes from the live open presentation when Claude is in the PowerPoint add-in, or from an uploaded `.pptx` file in chat. Claude identifies the environment first. Neither route alters the deck, and because the skill is read-and-report only, both follow an identical workflow.

| | Number check on extracted text | Visual verification |
|---|---|---|
| Input | A markdown-like file with markers such as `## Slide 1` and `## Slide 2`, each followed by that slide's text | Each slide |
| Method | A script | Standard visual verification checks |
| Targets | Conflicting values for the same metric category on different slides | Missing chart source citations, missing axis labels, typography inconsistencies, number and date format drift, footnote and disclaimer gaps |

The script is run as follows:

```bash
python scripts/extract_numbers.py /tmp/deck_content.md --check
```

It groups values as revenue, EBITDA, multiples or margins, and it reduces $500M, $500MM and $500,000,000 to the same number before comparing them. The skill rates this step as the likeliest to find an error that survived a person's repeated readings.

Extracted text has blind spots, and for that reason the skill says not to skip the visual pass. Overlaps, overflow and contrast issues do not appear in the text, and a chart that lacks a source citation looks the same in a text dump as a properly sourced chart. The visual pass also looks for formatting drift, such as 1,000 and 1K both used within one deck.